A student teacher drafting goals keeps writing that pupils "understand" a standard, and her mentor asks what that would look like on paper. The `k12-check-for-understanding` skill in Anthropic's `anthropics/k12-teacher-skills` repository rules out that phrasing for the Learning goal row of its teacher guide. It tells Claude the goal is not "students understand [standard]".

The required form is two sentences, one thought each, under about 30 words. The first states what a student who has this can do. It begins "Students can …" and is scoped to the confirmed focus, the particular piece of the standard that the check targets. The second states how that ability shows up in these items. The result names an action and ties it to the questions on the handout, which is the concreteness the mentor was asking for.